`client.organization.rate_limits.list()` in the Anthropic Python SDK can be iterated directly, and it fetches more pages of the Claude Rate Limits API organization endpoint as the loop advances. The outer loop prints each entry's group type, adding model names only if `entry.models` has any. The inner loop prints every limiter with its value. Admin API credentials are required.

```python
import anthropic

client = anthropic.Anthropic()

for entry in client.organization.rate_limits.list():
    models = f" ({', '.join(entry.models)})" if entry.models else ""
    print(f"{entry.group.type}{models}")
    for limit in entry.limits:
        print(f"  {limit.type}: {limit.value}")
```